`Couldn't open Claude Desktop` is the Claude Code error for a failed system command behind `/desktop` (alias `/app`) in a session or `claude --desktop` in the shell. The failed command appears in parentheses, as in this macOS example:

```text
Error: Couldn't open Claude Desktop (`open` exited 1: LSOpenURLsWithRole() failed for the URL claude://resume?session=<session-id> with error -10814). Open Claude Desktop and try again.
```

After `/desktop`, the session stays in the terminal. `claude --desktop` prints the message without the `Error:` prefix and exits with status 1.